**Why set `max_retries=10` in an async tools loop?**

*I saw `max_retries=10` in a Python loop for Messages API async tools. Looks excessive. Can I drop it and keep the default?*

Keep it. The SDK client's default is 2 retries, and a short API overload can end the loop within seconds at that setting. In an async tools loop the cost is high, because your application has slow work in progress, such as a test run whose call was answered with `status: "running"`. When the loop ends, its `finally` block stops the work that's still running, so a brief overload cancels jobs that take minutes.

Raising the client's retries to a value such as `max_retries=10` guards against that. Raise the retries in whichever SDK you use for the loop.